**Activation and execution in Agent Skills**

Activation is the stage in which an agent matches a user's request to an Agent Skill's `description` and loads the full body of the `SKILL.md` file into context. Execution comes next: the agent follows the instructions in that body and adapts them to the request. With the dice-rolling skill `roll-dice`, a question about rolling dice triggers activation, and during execution the agent adjusts the skill's terminal command to the number of sides the user asked for.